**Can the Compliance API pull what our staff do in Claude in Chrome, or is it limited to other products?**

It can, in beta. On September 18, 2026, Anthropic's changelog announced that the Compliance API's local session endpoints now also return transcripts of Claude in Chrome sessions. Claude in Chrome is Claude used in the browser. The announcement marks the addition as a beta feature and names Claude Enterprise organizations as the account type that gets it. The word "also" matters here: Claude in Chrome transcripts were added to what the local session endpoints return, so those existing endpoints are where the browser transcripts come from.